Diego, a computer science student, complains that his screen reader keeps voicing spinner frames and long runs of border characters while Claude Code works. Text that updates in the same spot is hard for him to follow, so he has been muting speech until things settle.

Turning on Claude Code's screen reader mode removes those visual decorations. Spinners, progress animations, and in-place redraws are converted to plain text that reads in order. Decorative characters, box-drawing lines among them, are dropped. Diego needs Claude Code version 2.1.181 or later. He can launch one session with `claude --ax-screen-reader`, or make the change permanent in `~/.claude/settings.json`:

```json
{
  "axScreenReader": true
}
```